**Help with a prompt update, with the final say kept**

A developer maintains a gardening-advice app that calls the Claude API and is adopting Claude Opus 5.6. He wants assistance revising the app's prompts but doesn't want changes for problems he has never seen.

Claude Code can do the update through its `/claude-api` command, pointed at the prompting guide for that model. He enters:

```text
/claude-api update my prompts for claude-opus-5-6 using https://platform.claude.com/docs/en/build-with-claude/prompt-engineering/prompting-claude-opus-5-6. Only fix behavior that I confirm.
```

The final sentence limits the fixes to behavior he confirms. That fits the general advice for this migration: keep prompts that run on Claude Opus 5.5 and change them only where a behavior described in the guide shows up. The prompts being updated are those of his application; Claude Code builds its own and doesn't need the guide's snippets.